# Briefing: how Claude Tag handles the secret in a Bundle credential

This briefing covers the rules about secrets in the Bundle credential endpoints of Anthropic's beta organization API. A Bundle in Claude Tag holds credentials for the sessions that use it.

**A secret goes in untested.** `POST /v1/organizations/claude_tag/bundles/{bundle_id}/credentials` (Create Bundle Credential) adds a credential to a Bundle without trying the secret against the service.

**It does not come back out.** No response returns the secret. Fetching one credential with `GET /v1/organizations/claude_tag/bundles/{bundle_id}/credentials/{credential_id}` (Get Bundle Credential) gives the credential without it.

**Header values are withheld too.** A header for a credential to send is defined with `BetaClaudeTagBundleCredentialHeaderParam`. Its `name` is an HTTP header name of up to 128 bytes. Its `value` holds the entire header value, scheme included, such as `Bearer sk_...`, and can be up to 8,192 bytes long. The `value` is never returned, and the `BetaClaudeTagBundleCredentialHeader` object carries only `name`.

**Some updates need the secret again.** An Update Bundle Credential request must include it in two cases: when the change lets the credential match requests that it did not match before, and when the change alters a setting in `auth`.

**Deleting does not revoke.** `DELETE /v1/organizations/claude_tag/bundles/{bundle_id}/credentials/{credential_id}` (Delete Bundle Credential) removes the credential and the host access that it gave, and Claude Tag stops sending it within about a minute. There is no way to undo the deletion, and the secret is not revoked at the service.